**Q: To cut costs I'd like to send just the summarization call to some other model. Any downside for the thinking in my recent turns?**

There can be. With on-demand compaction on the Claude API (beta `compact-2026-09-04`), thinking in the kept turns (the ones after the summarized range) verifies only if every compaction request made since that thinking was produced ran on a model with preserved thinking, the feature that checks replayed thinking blocks against their signature. "Every" is literal: one compaction on a model without preserved thinking is enough to stop that thinking from verifying, even if the others ran on a suitable model.

Send the compaction request on the conversation's own model, under its `system`, `tools` and `thinking` settings.